**An admin toggle that reads inverted in the Compliance API**

When an admin turns off "Allow members to create personal environments", members can no longer create their own Anthropic-hosted environments for Claude Code, and they cannot start cloud sessions or scheduled tasks in such environments. The Compliance API's Get effective organization settings endpoint describes this from the blocking side, so the off position yields true. The setting's name carries the inversion in its suffix: `claude_code_personal_environments_disabled`.